`inbox-manager`, in Anthropic's Small Business plugin, requires Gmail or Microsoft 365 for its connected path and falls back to pasted or forwarded email text. `hiring-screener` requires Mail (Gmail or Microsoft 365) plus Calendar, and without them it takes resume uploads and produces drafts for manual send. `ticket-deflector` requires any one of a payments connector (PayPal, Square or Stripe), a CRM or Mail, and its zero-connector fallback is pasted text.